Assuming that any Opus can guide any Sonnet leads to rejected requests. A task running on Claude Sonnet 5.6 or Sonnet 5.5 cannot consult Claude Opus 4.8, Opus 4.7 or Opus 4.6, and a task on Claude Sonnet 5 cannot consult Opus 4.6. Meanwhile, a task running on `claude-opus-4-8`, `claude-opus-4-7` or `claude-opus-4-6` can consult Sonnet 5.6 or Sonnet 5.5. Family names therefore do not decide the valid pairs of executor (working model) and advisor (consulted model) in the advisor tool, a beta feature of the Claude API. The per-executor lists do.